A freelance engineer, Jonas, has his ticket-sorting prompt ready in a Python variable and needs the exact request that sends it. The simple classifier in the Claude Cookbook guide "Classification with Claude" uses the Anthropic Python SDK's `client.messages.create` method with Claude Haiku 5.5, whose model ID is `claude-haiku-5-5`.

```python
import os
import anthropic

MODEL = "claude-haiku-5-5"
client = anthropic.Anthropic(api_key=os.getenv("ANTHROPIC_API_KEY"))

response = client.messages.create(
    messages=[{"role": "user", "content": prompt}],
    stop_sequences=["</category>"],
    max_tokens=4096,
    model=MODEL,
)
```

Four arguments make up the call. The whole prompt travels as one user message, `max_tokens` is 4096, and `model` names the model. The stop sequence ends the reply just after the label, which assumes that `prompt` asks for the label between `<category>` tags. Jonas passes no `temperature`, `top_p` or `top_k`, since current Claude models, including Claude Haiku 5.5, do not accept them.